**Q: Who has to adopt WAG for it to work? I'm trying to figure out which kinds of vendors it applies to.**

Three kinds of participant can adopt Workload Authorization Grant (WAG), and because it is an open standard, any product in those categories is free to do so. Agent platforms are the issuers: they give WAGs to their agents. MCP servers are the acceptors: they take WAGs so that agents can act in them. Identity providers occupy the middle position, sitting between agents and MCP servers. Examples named in Anthropic's December 8, 2026 announcement include Claude Managed Agents and Claude Tag as platforms, Datadog and PostHog as MCP server providers, and Defakto as an identity provider.